A team that wants its hosted agent's system prompt, tools and sandbox kept under version control can store them as plain files. Claude Managed Agents supports this through the `ant` CLI. The system prompt is written as the Markdown body of `agents/<name>.md`, while `skills`, `mcp_servers`, `tools`, `model` and `name` go in the YAML frontmatter above it. The sandbox definition gets a YAML file of its own, `environments/<name>.yaml`. The setup-time command that turns these files into live resources is `ant apply`.